One `await` on the request is no longer enough for async raw-response code once the `anthropic` Python SDK is at 1.x. Reading the body has become an awaited step of its own, which breaks 0.x code that parsed the result directly. The rule applies to results of `.with_raw_response` on async clients, meaning `AsyncAnthropic` and the other `Async*` platform clients. The methods that became coroutines are `parse()`, `json()`, `text()` and `read()`, each of which now appears in one of these forms:

```python
await raw.parse()
await raw.json()
await raw.text()
await raw.read()
```